# How crm-autopilot Reaches Salesforce

The `crm-autopilot` skill belongs to Anthropic's small-business plugin, published in the GitHub repository anthropics/knowledge-work-plugins. Its reference file `salesforce-fields.md` lists the Salesforce objects and fields that the skill reads and writes. The list is a boundary: only those fields are in scope, and everything else in the owner's Salesforce org is left alone. The names in the file come from two places, the standard-object API names and the Headless 360 tool contract that Salesforce published.

Headless 360 is the server through which the skill reaches Salesforce. The business owner adds it as a custom connector. It does not appear in the plugin manifest, because it has an address specific to each org and its own OAuth client.

The server exposes four tools: `discover`, `describe`, `dispatch_readonly` and `dispatch`. Every Salesforce step in the skill uses them in the same three beats. First, `discover` receives a need in plain words, such as "find a contact by email", and returns ranked operations. Second, `describe` shows the parameters and any ordered steps of the chosen operation. The skill says never to skip this beat, since parameter names belong to the operation and not to the reference file. Third, one of the two dispatch tools makes the call.

Which dispatch tool depends on the kind of call. The skill tells Claude to use `dispatch_readonly` for any read and to reserve `dispatch` for the one write the owner approved. `dispatch` runs as the signed-in user with that user's access, and no delete operation exists.

The reference file also ranks itself below the live server: any operation name that `discover` returns overrides the file.